Claude Skills can be created by people with no technical background. The process has two parts on the user's side: identify a well-suited task, then describe it to Claude. Claude does the rest, building the skill and structuring it into a properly formatted skill file. Writing a custom skill directly is also an option for users who want to author their own.